**Outcome quality versus latency**

Ali Shazal and Matthew Koen, authors of Anthropic's commerce agents guide (September 2, 2026), reported that on agentic surfaces the quality of the outcome is what consistently moved retention, engagement and cart size. A relevant answer and a completed task mattered more to those metrics than marginal latency gains. Latency still matters in commerce, and they advise attacking it on two fronts without spending intelligence: minimize end-to-end latency through good engineering, and reduce perceived latency, since time spent watching an agent work reads as progress.